By the time a tester on a telescope-session planner looks at the address bar, it already shows a different page. She was supposed to edit the address that Claude opened, and it never stays on screen long enough.

She is testing connector sign-up, part of the beta service for signing in with Claude. The test adds the server to Claude as a custom connector, connects it, and then imitates a click on **Continue with Claude** by putting `&idp_hint=claude` on the authorization endpoint's URL. That parameter asks the server to sign the person in with Claude and skip its login form.

When the endpoint redirects at once, the browser's network panel is where to get its URL. Copy the endpoint's URL from the panel, add `&idp_hint=claude` to it, and load it again. If the planner has its own **Continue with Claude** page, click that page's button next.